**Proving that the early retry actually happened**

Hannah supports an internal help desk. Last week her team gave Claude Code a 60-second limit on waiting for a streaming response to start through their Claude apps gateway. A mobile developer says nothing feels different, and Hannah has been timing pauses with a stopwatch to find out.

The log gives a direct answer. The limit is the first-byte deadline, set with `CLAUDE_STREAM_FIRST_BYTE_TIMEOUT_MS`, which caps how long the first attempt waits for response headers. To confirm that it fired, Hannah has the developer start Claude Code with debug logging, work until a stall occurs, and then search the log for this text:

```text
[first-byte] no response headers
```

A match confirms that the deadline fired. She also asks for the developer's version, since the variable requires Claude Code v2.1.307 or later on that machine.